To fill a pivot table, a travel-booking site's engineer runs a separate Claude cost query for each column (workspace, model, tier and so on) and then finds that the results cannot be joined. For this Claude Console organization, the beta Usage and Cost Analytics API returns daily cost across seven dimensions in one request. With the Python SDK:

```python
client = anthropic.Anthropic()

rows = client.beta.organization.analytics.cost.list(
    starting_at="2026-10-05T00:00:00Z",
    ending_at="2026-10-12T00:00:00Z",
    time_bucket_width="1d",
    group_by=[
        "workspace_id",
        "model",
        "service_tier",
        "context_window",
        "inference_geo",
        "cost_type",
        "token_type",
    ],
    limit=1000,
)

for row in rows:
    print(row.starting_at, row.group.model, row.group.token_type, row.cost.amount)
```

All seven dimensions are attributes of `row.group`, `row.starting_at` is the start of the day's bucket, and `row.cost.amount` is the cost. `limit=1000` sets only the page size, because the SDK fetches the remaining pages during iteration.